**I renamed my memory store but the Managed Agents session still shows the old name. Bug? Also, can I pick the mount path myself?**

That is expected behavior. The `name` and `description` on a session's `memory_store` resource are snapshots taken when the store was attached, and later edits to the store's name do not carry over to that resource.

As for the path, `mount_path` on a memory store resource is output-only, so you read it and do not set it. It is derived from the store's name and tells you where the store sits in the session container's filesystem, for example `/mnt/memory/user-preferences`. All three fields are optional on the resource, which is listed under `resources` in the beta Managed Agents session object.